Confirming the right add-in before deleting anything takes three steps: list the registered add-ins, preview the removal for one ID, then apply it. Anthropic's claude-for-msft-365-install plugin builds this flow into its `clear-addin-cache` scripts for sideloaded Claude for Office manifests, where deletion happens only with `-Apply` (Windows) or `--apply` (macOS, where the ID flag is `--id <GUID>`). Supplying the ID directly is the preferred input, though a path such as `~/path/to/manifest.xml` can stand in so that the `<Id>` is read from the file.

```powershell
.\scripts\clear-addin-cache.ps1                  # list, do nothing
.\scripts\clear-addin-cache.ps1 -Id <GUID>       # dry-run
.\scripts\clear-addin-cache.ps1 -Id <GUID> -Apply
```